**Q: Does denying `Delete*` stop people from deleting individual memories in a memory store? Claude Platform on AWS.**

No. Writes to individual memories map to the `aws-external-anthropic:UpdateMemoryStore` IAM action. `CreateMemoryStore` and `DeleteMemoryStore` apply to the store as a whole. These routes all use `UpdateMemoryStore`:

```text
POST   /v1/memory_stores/{id}/memories
POST   /v1/memory_stores/{id}/memories/{id}
DELETE /v1/memory_stores/{id}/memories/{id}
POST   /v1/memory_stores/{id}/memory_versions/{id}/redact
```

The first three create, update and delete a memory, and the last redacts a memory version. A policy denying `aws-external-anthropic:Delete*` still permits deleting single memories and redacting versions. Likewise, a policy denying `aws-external-anthropic:Create*` still permits adding memories. Deny `UpdateMemoryStore` to block these four routes.